**Why `served_version_id` is sent on every pipeline run**

The `served_version_id` request in the Claude Enterprise Plugins API (`POST /v1/organizations/plugins/{plugin_id}`) does more than change the served version. Each successful request sets the plugin's pin, which keeps members on one version, through the API again, and it cancels any wait. A release pipeline should therefore send it on every run, including runs that promote no build and find the wanted version already served. The ID must come from the pipeline's own records, because the plugin's current `served_version_id` might name a version saved in claude.ai.